# Handoff briefing: inheriting a service that runs on Claude Opus 5.5

You now own a service that calls Claude Opus 5.5. Start with these four things.

**The model still works.** Claude Opus 5.5 came out on September 22, 2026, and its status is "Active (legacy)". Legacy means that a newer Opus model exists, while active means that requests are still served. Retirement will not happen before September 22, 2027. Read that date as the earliest possible retirement, not as a scheduled shutdown.

**A successor is available.** Anthropic suggests that users of Claude Opus 5.5 consider migrating to Claude Opus 5.6, the current Opus model. Several headline numbers do not change: $4 per million input tokens, $20 per million output tokens, a 1M-token context window and 128K tokens of maximum output. The reliable knowledge cutoff moves forward from June 2026 to October 2026. A migration guide covers what changes between the two versions.

**The model string depends on where the call goes.** When you search the codebase, expect up to three spellings:

| String | Where it is valid |
| :-- | :-- |
| `claude-opus-5-5` | Claude API, Claude Platform on AWS, Microsoft Foundry, Claude Models on Google Cloud (Google managed), Claude Models on Google Cloud (Anthropic managed) |
| `anthropic.claude-opus-5-5` | Amazon Bedrock |
| `global.anthropic.claude-opus-5-5` | Amazon Bedrock (bedrock-runtime) |

Claude Platform on AWS takes the unprefixed string even though it has AWS in its name. Only the two Amazon Bedrock options add a prefix.

**Limits can be looked up in code.** If you find token ceilings typed in as constants, you have an alternative: the Models API lets a program query the limits and capabilities of Claude Opus 5.5.